# Decision Guide: Claude Mobile App or Claude for Desktop for Messaging Tasks

Claude handles messages in different ways on a phone and on a Mac, and the task decides which app fits.

| What you want to do | Where to do it |
|---|---|
| Draft a new message, email or calendar event | Claude mobile app on iOS or Android |
| Find a location through the device's apps | Claude mobile app on iOS or Android |
| Read an existing Messages thread and write an Apple Note from it | Claude for Desktop on a Mac, with extensions |
| Read a Messages thread and send a reply | Claude for Desktop on a Mac, with "Read and Send iMessages" |

**Choose the mobile app for something new.** On iOS or Android, Claude connects with the device's system apps, so a chat can produce a drafted message, email or calendar event, or turn up a location.

**Choose the Mac when the job starts from an existing thread.** "Read and Send iMessages" and "Read and Write Apple Notes" are extensions of the desktop app rather than iPhone integrations, and the reading and note writing take place on the computer. The first extension works in both directions: Claude can read what a potluck host asked for and then send the host a message saying that you will bring brownies.

**Look beyond Messages when the conversation lives elsewhere.** Claude connects to a variety of communication tools, and the same pattern of reading, researching and saving a note carries over to them. A team that has been discussing a workshop in Slack is one case: Claude can read those messages, research venues nearby and save a planning timeline to Notes.